**The list of add-ons vanished, and nobody touched its switch**

A museum's collections team can no longer browse for add-ons in their Claude app. Hana, the administrator, is sure that no one changed the switch that shows that catalog.

Two controls in Claude Desktop can hide the extension directory: the "Show extension directory" switch, and the "Block all desktop extensions" option, which also hides the directory. The Compliance API activity feed, `GET /v1/compliance/activities`, records a change from either control under the same update type, `claude_desktop_extension_directory_hidden` (`ClaudeDesktopExtensionDirectoryHidden`), in the `updates` array of a `ClaudeOrganizationSettingsUpdated` activity.

For both `current_value` and `previous_value`, true means the setting hides the extension directory in members' apps, and false or null means it does not. To see whether the blocking option was behind the change, Hana can also look for a `claude_desktop_extensions_blocked` update, which records that option being chosen or cleared.